**Tool definitions: model IDs grouped by family**

Tool definitions on Claude Platform work with these models:

| Family | Model IDs |
| --- | --- |
| Opus | claude-opus-5-6, claude-opus-5-5, claude-opus-5, claude-opus-4-8, claude-opus-4-7, claude-opus-4-6, claude-opus-4-5-20251101 |
| Sonnet | claude-sonnet-5-6, claude-sonnet-5-5, claude-sonnet-5, claude-sonnet-4-6 |
| Haiku | claude-haiku-5-5, claude-haiku-4-5-20251001 |
| Fable | claude-fable-5-2, claude-fable-5-1, claude-fable-5 |
| Mythos | claude-mythos-5-2, claude-mythos-5-1, claude-mythos-5, claude-mythos-preview |

The five families account for 20 model IDs in total, and the feature's status is stable.